**Q: I'm new to the Zoom SDKs and need to count usage minutes as they happen. My plan was to call the API every few minutes. Isn't that the most accurate way?**

The Zoom plugin's Minutes Calculation for Billing guide says otherwise. Its first best practice for accurate tracking is to use webhooks for real-time tracking, which it describes as "More accurate than periodic API polling." A webhook is an event notification that your server receives at an endpoint, as opposed to your code asking the API for updates on a timer.

The guide's Meeting SDK example sets up a `/meeting-webhook` endpoint and handles four events: `meeting.started`, `meeting.ended`, `meeting.participant_joined` and `meeting.participant_left`. On `meeting.ended`, it writes the meeting's duration and participant count to a database for billing.